A secondhand record shop catalogues vinyl from supplier sheets with Claude's help. Its developer writes well and dislikes repeating himself, so his instructions say "pull" in one line, "retrieve" in the next, and call the same slot a "box" and later an "element".

Variety works against him in an Agent Skill, the `SKILL.md` instructions that Claude reads for a task. The guidance is to choose one term and use it throughout, because consistency helps Claude parse and follow instructions. He should always write "extract" and not mix in "pull," "get" or "retrieve." He should always write "field" and drop "box," "element" and "control." Likewise "API endpoint" stays fixed, with no switching to "URL," "API route" or "path."

```markdown
1. Extract the artist field
2. Extract the catalogue number field
3. Send each field to the API endpoint
```

The rewritten steps repeat the same three terms on purpose.